**How an MCP server learns which client sent a request**

For display, logging and debugging, a Model Context Protocol (MCP) 2026-07-28 server can read the name and version of the client software from a request's `_meta` metadata. That information is self-reported and goes unverified by the protocol, so a server SHOULD NOT base security decisions on it or alter its behavior because of it. It arrives as an `Implementation` object, in which `name` and `version` are the only required fields, under the key `"io.modelcontextprotocol/clientInfo"`. Unless a client has been specifically configured to leave it out, it SHOULD send the key with each request.